**New here: the dreamed store is great except for one outdated project name. How do I fix just that?**

Edit that memory yourself. The output of a dream in Claude Managed Agents (a research-preview feature that reorganizes agent memory) is an ordinary memory store in your workspace, and targeted changes to individual memories go through the Memory Stores API, applied directly to the output store. Its ID is in the dream's `outputs` array.

Avoid putting the correction in the `instructions` of another dream. That field gives high-level guidance to a synthesis pass over the inputs, so a command to rename one item in one line generally produces no change. After the edit, attach the output store to future sessions as a `memory_store` resource.